**No `tree_size` field in the consistency proof JSON. Where's the new size?**

It is inside `checkpoint`. A consistency proof from the Access Transparency transparency log (beta, Compliance API) has three fields:

- `type`: always `transparency_log_consistency_proof`.
- `hashes`: an array of base64 proof hashes, in RFC 9162 order.
- `checkpoint`: the latest signed checkpoint, which the proof extends to and which carries the tree size.

```json
{
  "type": "transparency_log_consistency_proof",
  "hashes": [
    "dGw0aPzu2N0pdc4C5ZAvNIbkXF7J6F9ZQLkPpV6v8Vg=",
    "9PSWm1T9RUmhjF6z6YQzB9CW6E2m2n3mK0aVgqf5Qm0=",
    "..."
  ],
  "checkpoint": "axt.anthropic.com/25f6429a-3293-49bf-afed-cb312911554b\n1207\nC6C4HzGRqDNlbu54LWCvpDX0NcB5DRTmLcjM4u5vWUI=\n\n— axt.anthropic.com/25f6429a-3293-49bf-afed-cb312911554b q83vATBFAiEAvL8m…(base64)…\n"
}
```

In this response from `GET /v1/compliance/transparency_log/consistency`, the tree size is `1207`, on the line after the log's origin string. Response shapes can change during the beta.